**Question:** We already assert the response's `model` field in our Claude eval. Someone suggested also looking at the provider's billing data. Overkill?

**Answer:** It's a single extra step, and a worthwhile one. Where the provider exposes usage or billing records, cross-check your eval's aggregate against them once. You don't need to repeat it per call, because the `model` assertion already covers every request.

The reason for a second safeguard is how much is at stake. A score produced by a model other than the one you asked for measures nothing, and silent substitution may not surface anywhere apart from that response value. If your provider offers no such records, the per-call assertion is the check you have, so keep it in place.